**I've got an agent ID and an environment ID from Claude Managed Agents and no idea which request made them. Can my traces tell me?**

They can, if SDK tracing was on at the time. With the Claude SDK's OpenTelemetry tracing, a call that creates a resource records the new ID on its own span. `anthropic.agents.create` carries `gen_ai.agent.id`, and `anthropic.environments.create` carries `anthropic.environment.id`. Search your backend for the ID under that attribute and look for the create span:

```
anthropic.agents.create  [CLIENT  OK  0.16s]
  gen_ai.agent.id = agent_01Rn9W7qwgEHGV6cNc9Kmgpx
  anthropic.request.id = req_011Cg1Mqad5pkAMgdir3L3mq
  http.response.status_code = 200
```

The span also shows `anthropic.request.id`, which identifies the creating request. This output came from the Python SDK, and span names and attributes are the same across the official SDKs. Tracing is in beta, so they can change between versions.